**Q: I'm new to the Compliance API. We set up custom roles for our admins, and I'd like a history of who created them and who got them. Which activity names do I look for?**

Custom roles belong to RBAC (role-based access control), so their types start with `rbac_role_`. An admin creating, editing or deleting one is recorded as `rbac_role_created`, `rbac_role_updated` or `rbac_role_deleted`. Giving the role to a principal is `rbac_role_assigned`, and taking it away is `rbac_role_unassigned`.

Three other role-related types are worth adding to the `activity_types[]` filter of `GET /v1/compliance/activities`: `role_assignment_granted`, `role_assignment_revoked`, and `primary_owner_transferred`, which records the primary owner role passing to another member of the organization.